As routine upkeep, a moving company's operator replaced the key that signs workers' tokens in self-hosted Claude Managed Agents. A few days later, an upgrade has to be rolled back using an older backup, and the operator wonders how to avoid running on the retired key.

The database stores that key, so the restored copy holds the old one. Delete it after the database swap, and the server creates a new key when it starts. On Kubernetes, connect to `<database>` as `<role>`, both named in the connection string, and run:

```sql
DELETE FROM store_config WHERE key = 'worker_token_key';
```

On Docker Compose, run this in the old release's Compose directory:

```bash
echo "DELETE FROM store_config WHERE key = 'worker_token_key';" \
  | docker compose exec -T postgres sh -c 'psql -U "$POSTGRES_USER" -d "$POSTGRES_DB"'
```

The deletion is called for when the key was replaced since the backup.